**`strictKnownMarketplaces`**

`strictKnownMarketplaces` is a Claude Code managed setting that allowlists the sources plugin marketplaces may be fetched from. It can also be spelled `allowedMarketplaces`, an alias that needs Claude Code v2.1.232 or later. An empty list blocks every source, the official marketplace included:

```json
{ "strictKnownMarketplaces": [] }
```

The setting has three limits. It doesn't register a marketplace on the machine, it doesn't restrict the entries inside a marketplace it allows, and it doesn't block `--plugin-dir`.